**Is the lock in the Linked billing refresh sample enough for three replicas?**

*We run our token refresher on three replicas. The sample already has a lock, so concurrent refreshes are covered?*

Only within a single process. Anthropic's Python sample for Linked billing, part of the Claude Platform OAuth beta, keeps one `threading.Lock` for each customer connection:

```python
connection_locks: defaultdict[str, threading.Lock] = defaultdict(threading.Lock)

with connection_locks[connection_id]:
    tokens = load_tokens(connection_id)
    # refresh, then save the new tokens
```

It takes the lock before `load_tokens()` reads your secret store and releases it after the new tokens are saved, so two threads can't refresh the same customer at once. Your other replicas never see that lock. With several replicas, you need to supply a lock that all of them share and hold it over the same span.